**What is an "effective fallback request," and why is mine invalid?**

*I gave a `fallbacks` entry its own settings, using only supported fields, and the Claude API still returned a 400.*

The effective request is your request with the entry's settings applied on top, and it has to be valid for the model that the entry names. In server-side fallback (beta `server-side-fallback-2026-07-01`), which retries refusals on another model, an invalid combination returns this `invalid_request_error`:

```text
the effective fallback request for '{entry}' is invalid with `fallbacks[].{field}` overridden: {reason}
```

The placeholders guide the repair. `{entry}` identifies the fallback, `{field}` is the overridden setting, and `{reason}` explains the problem. Adjust that field on the entry according to `{reason}`.